# IronFlock: A Claude Connector for Industrial Operations

IronFlock is a connector listed in the Claude marketplace. It links Claude to four parts of the physical world: industrial machines, IoT (Internet of Things) devices, edge applications and operational data. The listing sums up its purpose this way: "Connect Claude to your industrial machines and IoT data with IronFlock, bringing real-world manufacturing insights into your AI workflows."

## Intended users

IronFlock's listing names four groups of users: engineers, production teams, system integrators and developers. For each of them, the connector offers a way to interact with their connected infrastructure through Claude.

## Looking into operational data

Several of the capabilities that IronFlock describes concern finding out what is happening in an operation. A user can explore industrial projects along with their connected machines and IoT devices. Machine telemetry, production data and operational KPIs (key performance indicators) can be analyzed in natural language, so a person puts the question to Claude in ordinary words. The connector also lets a user query project databases, investigate anomalies and identify operational issues.

## Requirements and access

Two things must be in place before the connector can be used: an IronFlock account and an API key. Access then rests on two controls. One is the scoped API key, meaning a key limited to a defined range of access. The other is the set of user permissions that already exists in IronFlock. The listing states the arrangement in one sentence: "Access is governed by scoped API keys and existing IronFlock user permissions."